**`display_name` and repeated Create Bundle requests**

`display_name` is not unique among Claude Tag Bundles: two Bundles may share one. As a result, sending the beta Claude Tag API's Create Bundle request a second time makes a second Bundle.

```
POST /v1/organizations/claude_tag/bundles
```

After a timeout or a 5xx error, a caller should wait briefly and list the Bundles with `GET /v1/organizations/claude_tag/bundles` before it sends the create request again.